A coding agent is interrupted while its test job is partway through, with some output collected but not yet shown to Claude. The developer's first draft closes the call with the single word "cancelled".

On the Claude Messages API, the test run is an async tool call: it was answered with a `running` result, and the real result was due later. A `failed` result that ends such a call early has three parts in its `content`, in order. It starts with what identifies the work, such as the job ID. Next comes any output that hasn't been sent. It ends with the sentence `This tool call was stopped before it finished. Its outcome is unknown.`

```json
{
  "type": "tool_result",
  "tool_use_id": "toolu_01",
  "content": "Job 12: FAILED test_login. This tool call was stopped before it finished. Its outcome is unknown.",
  "status": "failed"
}
```